**Q: Which commands get the Sentry triage Managed Agents quickstart running, in what order?**

The Sentry triage quickstart, in `managed-agents/sentry` of anthropics/claude-quickstarts, uses four commands:

```
uv sync
./agents/setup.sh --org <slug> --project <slug>
uv run python deploy.py
uv run python run_now.py
```

Replace each `<slug>` with the slug of the Sentry organization and project to triage. The second command involves a manual step: while `setup.sh` runs, you approve access in the browser, and the quickstart's `CLAUDE.md` tells Claude to stop while you do. On Sentry's screen, only **Inspect Issues & Events** and **Seer** should stay checked. Once setup finishes, continue with `deploy.py` and then `run_now.py`.